**"No session is running" replies to `!fast`**

`No session is running in this channel.` is Claude Tag's answer when `!fast` is sent at the top level of a Slack channel that lacks a session of its own; run it in a thread instead. `No session is running here, so there is nothing to switch.` answers `!fast off` in a thread where Claude has no session. If you enabled fast mode at the top level, send `@Claude !fast off` there, not under Claude's confirmation. Otherwise do nothing, since a new session in the thread begins at standard speed.